On Friday, Ben switched models halfway through a Claude Code session to get past one stubborn bug. On Monday he is surprised to see that his new session opens on Friday's model.

This is how in-session commands work in Claude Code: they mostly save the choice. When Ben changes a setting in `/config`, Claude Code writes it to his settings files. When he picks a model with `/model`, Claude Code saves that model as his default for new sessions.

To restore his usual default, Ben runs `/model` and selects his regular model again. Next time he wants a temporary switch, he runs `/model` and presses `s` on the model's row, which changes the model for the current session only. If he knows before launching, he can instead start Claude Code with the `--model` flag, which also isn't saved.